**Q: Claude needs to answer questions from a very long manual. Surely the only way is to paste the whole thing into the prompt?**

Pasting everything is not the only option. On the Claude API you can give the model a narrower route to the document: provide a tool that returns only the pages or fields a task needs. The rest of the manual then stays out of the context, so the model has fewer input tokens to process.

The trade-off is that this approach can add an extra call or more tokens downstream. Whether the smaller prompt makes up for that depends on your workload, so run both designs through an eval that measures latency and accuracy, and choose from the results.